**`tool_result` after a `str_replace` call**

A `tool_result` block reports to Claude what happened when the developer's application ran a text editor tool command. For `str_replace`, which swaps one string in a file for another, the application performs the edit itself and then sends the block inside a `user` message through the Claude Messages API. The `tool_use_id` field repeats the `id` of the `tool_use` block that asked for the edit.

```json
{
  "role": "user",
  "content": [
    {
      "type": "tool_result",
      "tool_use_id": "toolu_01PqRsTuVwXyZAbCdEfGh",
      "content": "Successfully replaced text at exactly one location."
    }
  ]
}
```